Standing up Claude Code in Amazon Bedrock, giving it a team's conventions through CLAUDE.md, and converting everyday workflows into agent skills that can be reused were the three tasks promised to attendees of one 45-minute Code with Claude session. The session that listed these steps in its description was titled "AI with Claude on AWS: From Code to Orchestration."